Marco built a dashboard for a travel agency's booking agent, and it turns red whenever the agent is not busy. Staff now get alarms for brand-new jobs and for brief hiccups that clear up on their own.

The fix is to read the `status` field of the session object in Claude Managed Agents (beta API), as returned by Create Session (`POST /v1/sessions`). It takes four values:

- `"idle"`: the agent is waiting for input, including user messages or tool confirmations. Sessions start here.
- `"running"`: the agent is actively executing.
- `"rescheduling"`: a transient error occurred and the session is retrying automatically.
- `"terminated"`: the session has ended.

Marco can show `"idle"` as waiting for input and `"rescheduling"` as retrying. He should not treat `"terminated"` as success or as failure by itself, because it covers both an error and completion.